**Q: I build agents, and I'm curious about Sage, the Epilepsy Foundation's Claude-powered assistant. Did the team have to write every behavior into its prompt?**

No, by the account of David-Alexandre Jost, the Foundation's Chief Technology and Innovations Officer. He told Anthropic that Sage began showing behaviors the team never programmed, and that a closer look traced them to the content it had ingested. The Foundation's lifestyle articles give real recommendations, such as how to handle a situation at school or how to make the most of a few minutes with a neurologist, and Sage learned on its own to offer that kind of guidance. Jost's conclusion: "We do not have to prompt everything into the agent. A lot of it is already in the knowledge base we built."